**Q: I'm the Owner of our Claude Team organization. If I enable Microsoft 365, can everyone just sign in with their work accounts?**

Not until a second step is done on the Microsoft side. For work or school accounts, a Microsoft Entra Global Administrator must grant a one-time, tenant-wide consent for Claude's Microsoft 365 connector. Every tenant needs this consent, and without it your people will see an error during authentication. Your own step is also required: on Team and Enterprise plans, the Claude organization's Owner or Primary Owner enables Microsoft 365 for the organization. Both have to be in place before anyone in your organization can connect an account.